To control which GitHub Actions runs may change Claude API resources with the `ant` CLI's `ant apply`, put the job in a protected GitHub environment that has required reviewers and is limited to `main`. Declaring `environment: agents-prod` also shapes the job's identity token, whose `sub` claim becomes `repo:<owner>/<repo>:environment:agents-prod`. The Workload Identity Federation rule, which should be enabled solely for the workspace in `claude-lock.json` so that no workspace ID is needed during the token exchange, has to match this value in its `subject_prefix`.